**`fallback_credit_token`, `fallback_has_prefill_claim`, `recommended_model`: presence rules**

These three members of `stop_details` don't appear on every Claude API refusal (`stop_reason: "refusal"`).

| Field | Present when |
| --- | --- |
| `fallback_credit_token` | One of the fallback credit betas is used |
| `fallback_has_prefill_claim` | One of the fallback credit betas is used |
| `recommended_model` | The request set `fallbacks` |

The value of `recommended_model` is a hint. The refused request might not be valid for the model that it names.